**Worked example: three roles using the Claude Enterprise plan**

Anthropic's September 10, 2024 announcement of the Claude Enterprise plan argued that an expanded context window, combined with the Claude features called Projects and Artifacts, makes Claude an end-to-end solution for taking an initiative from idea to work output. The context window, the amount of material Claude can work with at once, was 500K on this plan. Anthropic compared that size to hundreds of sales transcripts, dozens of 100+ page documents, or medium-sized codebases, and said that ingesting such knowledge enables Claude to give deep, function-specific guidance.

Consider one company with three people on the plan, each following a use Anthropic described.

*The marketer* brings market trends to Claude and works with it to turn them into a campaign.

*The product manager* uploads product specifications, and Claude builds an interactive prototype from them.

*The engineer* connects a codebase to get help troubleshooting errors and identifying optimizations. For this role, Anthropic introduced a native GitHub integration with the plan. The engineering team syncs its GitHub repositories with Claude and can then iterate on a new feature, debug an issue, or onboard a new engineer while working alongside the code. On the announcement date this integration was in beta and open to early Enterprise plan users. Anthropic said it planned to make it more broadly available later that year.